Using an `if`/`else` with two branches, a developer sorts every turn of a fitness-coaching chat into "our prompt drifted" or "the cached entry was missing". Some turns land in a bucket that makes no sense.

Cache diagnostics in the Claude Messages API compares a request with the one named in `diagnostics.previous_message_id`, and its result can be read against `usage.cache_read_input_tokens` only on turns that passed a real `previous_message_id`. Even then, three outcomes must be filtered out before classifying:

- `cache_miss_reason` is `null`: the comparison is still pending, so check the next turn.
- `type` is `previous_message_not_found`: no comparison was produced.
- `type` is `unavailable`: again, no comparison was produced.

Note that `{"cache_miss_reason": null}` differs from `diagnostics` itself being `null`. The coaching app should give these turns, and first turns, a separate "inconclusive" label.